`modal_sandbox_webhook.py` is the Modal app in the Modal self-hosted sandbox demo of Anthropic's claude-quickstarts repository (`managed-agents/self-hosted-sandboxes/modal`). It receives Anthropic's `session.status_run_started` webhook. The app accepts POST requests only, caps the request body at 1 MiB and checks the delivery's signature. After those checks, the SDK poller drains the self-hosted environment's work queue, which holds the managed-agent sessions waiting to be claimed. The app uses these two SDK calls, the first to verify the webhook and the second to drain the queue:

```python
client.beta.webhooks.unwrap()
client.beta.environments.work.poller(drain=True, auto_stop=False)
```